**When new approval rules start to count**

Edited approval rules do not judge the pull request that proposes them, since that pull request is held to whatever the default branch contains. Merging is the turning point. Pull requests opened afterward use the updated rules, and open ones switch at their next evaluation, although the previous copy may still be read for a few minutes. This is how Claude Approvals handles a change to its policy file, `.claude/approvals.yml`.